Home inspectors dictate findings room by room into an app built on `claude-sonnet-5`. The product plan calls for one reply shape during the walkthrough (room, defect, severity) and a different shape for the closing report, all in the same chat.

The app holds that chat in a message thread, the beta Messages API feature (header `message-threads-2026-08-12`) in which later requests carry only new messages. Structured output, meaning replies that follow a defined format, works with the thread's SDK helper, but the choice is made at the start. The output format is given when the helper is created, and no later turn can swap it for another.

So the TypeScript developer settles the design before the first turn. A single format can hold the fields for both findings and the report. Otherwise, the closing report belongs in a new thread whose helper is created with the report format.